While reading logs from a real estate research bot, a developer finds a response with an `mcp_tool_use` block and no result after it. The bot also uses async tools, in which slow custom calls get a `status: "running"` result first and the outcome later. He suspects that a block was lost.

The Claude Messages API can return such a response. A `server_tool_use` or `mcp_tool_use` block is unfinished when no later block in that response has its `id` as `tool_use_id`. The API runs the call when the application sends the next request.

What to send depends on `stop_reason`. For `pause_turn`, he sends the response back with no `user` message after it. For `tool_use`, he answers the response's `tool_use` blocks in one `user` message. For another value, such as `max_tokens`, he leaves the response out of `messages`.